Some Model Context Protocol (MCP) servers list a tool for their own interface without offering it to Claude. In a Claude Code cloud session, such a tool is among the ones Claude can't use, so it lowers the number of available tools. What you do depends on your role. As a user of someone else's server, you have nothing to repair. As the server's maintainer, you can make the tool available to Claude by putting `model` in the tool's `_meta.ui.visibility`.